To keep track of where you are in a course on AI or Claude, and to collect a completion badge for it, you need to be signed in to Claude Academy with a Claude account. The kind of account is flexible. You can use a personal account on the free tier, so there is no need to upgrade to a paid plan or to obtain an account through an employer first.